**`specification/archived/` in MCP extension repositories**

`specification/archived/` is a directory in a Model Context Protocol (MCP) `ext-<area>` repository, the kind of repository that holds official extensions. SEP-3392 (Extension Lifecycle, created 2026-09-25) assigns it two kinds of content: extensions that have been promoted to Core, meaning into the core specification, and extensions that have ended. It sits beside the `experimental/`, `beta/` and `stable/` stage directories under `specification/`.